`aws kms create-key` is the AWS CLI command that creates the KMS key for customer-managed encryption keys (CMEK) on Claude Platform on AWS. Save your key policy as `key-policy.json` first, and substitute the key's region for `<REGION>`:

```bash
aws kms create-key \
  --region <REGION> \
  --description "Anthropic CMEK" \
  --key-usage ENCRYPT_DECRYPT \
  --policy file://key-policy.json
```

The output contains `KeyMetadata.Arn`. Copy that value, since the person who adds the key in Claude needs it.